**Salesforce plugin skills appear, but no Salesforce tools**

When Claude Desktop users have the Salesforce plugin's skills and none of its Salesforce tools, the managed MCP server entry is worth checking, since that is the result of having no entry. Claude Desktop connects the MCP server defined in the plugin with the admin's client ID, and it finds the admin's entry by name. For the match to happen, the entry must be named exactly `salesforce`.